**Q: I edited my widget's HTML, closed the Claude Desktop window and reopened it, and I still see the old version. I suspect closing the window isn't enough. Correct?**

Correct. The `build-mcp-app` skill in Anthropic's `mcp-server-dev` plugin warns that Claude Desktop caches UI resources aggressively. UI resources are the interactive components that an MCP app server serves for rendering inline in the chat, and your widget HTML is one of them. After editing that HTML, the skill says to fully quit the application, with ⌘Q or Alt+F4 rather than a window close, and then relaunch it. The full quit and relaunch forces a cold re-fetch of the resource.